The agent behind a changelog-writing service clones customer projects and summarizes their commits. Its owner allowed a code host for downloads and believes traffic can only flow inward.

That belief is wrong for a cloud environment in Claude Managed Agents (beta). Under `limited` networking, the environment grants access by host and not by operation. Once a host is allowed, the sandbox can send it any request, including uploads such as `git push` or a package publish, using whatever credential the command supplies. Go's module services, such as `proxy.golang.org`, are the exception, since they accept only some `GET` and `HEAD` requests.

This matters because customer projects are untrusted input. A prompt injection, meaning planted instructions that change what the agent does next, can sit in repository files, fetched web content or third-party tool output, and could use the allowed host to copy files out. One mitigation is setting the `bash` tool's permission policy to `always_ask` or `auto`.